An open-source maintainer wants to try Claude Code once on a contributor's branch without any of the repository's automatic scripts running. Editing the shared project configuration and reverting it afterwards seems clumsy.

The scripts are hooks, handlers that Claude Code runs at set points in a session, and a command-line flag turns them off for a single run:

```bash
claude --settings '{"disableAllHooks": true}'
```

A value passed this way takes precedence over project and local settings, so it applies whatever the project says, even if `.claude/settings.json` contains `"disableAllHooks": false`. The hook definitions stay in their files, and the flag affects that one run.

The flag isn't a way around an organization's policy. Hooks that an administrator configured through managed policy settings can be disabled only by `disableAllHooks` set at the managed settings level.